Oct 15, 2026, 10:00–10:45 AM PT was the time slot Anthropic scheduled for a webinar on handling incidents with Claude inside Slack. The 45-minute agenda listed what happens when an alert lands, how an alert becomes a pull request that a person merges, and what admins control. Anthropic titled the event "Claude Tag on-call: A new teammate in your incident channel," after Claude Tag, the product it was to demonstrate.